A health coach hears that her employer is adding an AI assistant and asks whether her job is being phased out. At Wondr Health, the design of Wonda, the company's Claude-powered AI coach, keeps human coaches at the center. Wondr's coaches had been stretched thin by high-volume, repetitive questions. Each repetitive onboarding question Wonda takes on is meant to free a coach for conversations that require a human. The coaches' expertise, empathy, and clinical judgment remain the core of the program. The team behind Wonda described the principle: "The hybrid model was the design principle from day one: AI handles scale, humans handle depth." In practice, Wonda handles the opening onboarding conversation and builds the trust that leads the participant to a human coach.